**Long, plugin-connected and resumed conversations**

Long, plugin-connected and resumed conversations are the three types to include among captures (recorded Claude API request bodies) for a preserved-thinking diagnosis. "Long" means lengthy enough to trigger compaction or truncation. "Plugin-connected" means a plugin or tool joins in the middle of the session. "Resumed" means continued from storage or after a restart. Each type is needed only where the product has it. Preserved thinking, found on Claude Fable 5.1 among other models, invalidates `thinking` blocks that come after an edit to already-sent content.